A data engineer at a logistics company is building a warehouse table of connector activity and wants a fixed list of allowed values for the column that records which Claude product was used. He has been guessing labels such as "code" and "office" from memory.

The beta Get Connector Usage endpoint (`GET /v1/organizations/analytics/connectors`) defines the list. When a request includes `group_by[]=product`, each row's `product` field takes one of five values:

- `chat`
- `claude_code`
- `cowork`
- `office_agent`
- `chat_cowork_unified`

The last stands for Chat and Cowork unified, meaning Cowork's features inside claude.ai chat. All five are the canonical Cost & Usage product names, so he can adopt them unchanged. As a `filter[]` value, `chat_cowork_unified` is accepted only where Chat and Cowork unified is available. The endpoint requires a Claude Enterprise plan and an API key with the `read:analytics` scope.